Seed documents, in the corporate-legal plugin of Anthropic's claude-for-legal repository, are the materials a user uploads during setup, such as an issues memo, minutes, consents and an org chart. They drive format extraction. The plugin's `cold-start-interview` skill warns that skipping them silently means every future output will be in a generic template instead of the house format, so it tells Claude to request them and then actually wait.